Conversations in progress on the Claude API can have their thinking invalidated by a deployment, even one intended to protect it. Suppose a team rewrites its harness (the code that builds each request) so that history is only appended to, and the new build reaches sessions that started under the old one. If those sessions now receive a different `system` prompt or `tools` list, their history has changed. The mechanism that notices is the prefix check of preserved thinking, which compares what precedes each replayed `thinking` block with what preceded it originally.